**I wrote a test expecting an error for prefill plus extended thinking, and the request succeeded. Is that a bug?**

*I assumed the Claude API refuses the combination. The model is Claude Opus 4.5.*

Your assumption is off, and the API is behaving as designed. On Claude 4.5 and earlier models, a request can carry a prefill (an `assistant` message placed last in `messages`, which Claude continues) and also set `thinking.type` to `enabled`, which requests extended thinking. No error comes back. The API treats thinking as off for that request, so the response has no `thinking` block.

Rewrite the test to assert that no content block has the type `thinking`. Two other prefill mistakes on these models do return a 400 error: ending the prefill with whitespace, and also setting `output_config.format`.